# Worked example: limiting SSH and WSL downloads through MDM

An administrator wants to control which files users of Claude Desktop on 3P can download from an SSH host or WSL in Code. The managed-configuration key is `remoteFileDownloads` ("SSH and WSL file downloads"), an enum since version 5.1231.0.

**Picking a value.** The options are `all`, `limited` and `none`. Unset permits documents, images and small text, except that with no admin policy unset means `all`, which is everything but blocked types. The administrator rejects `all`, because these devices block `ssh` and `all` would allow bulk removal of files from a host with no app log. `none` is not a security boundary either, as users can still open files. The choice is:

```
remoteFileDownloads: limited
```

**Preparing.** All devices are updated first, since older versions can lose settings.

**Case A: MDM already sets the connection keys.** The key goes beside them. On Windows and macOS, machine policy hides per-user policy. If a bootstrap server or the Admin Console delivers configuration and omits the key, it wins over this profile.

**Case B: the key is alone in the profile.** The MDM value wins over the console, as it also does beside app-behavior keys. Standing alone, it marks the device as managed, with these effects:

- WSL sessions need `disableWslSessions` set to `false` machine-wide.
- Shell commands can lose network access until the user lists hosts in Setup.

Adding `allowedEgressHosts` to the profile may look like a fix for the second effect, but it would replace the user's configuration.